Finding out what happened on one question of an MCP server evaluation means comparing the prompt and expected response with what the agent (the Claude model running the task) actually answered. A ✅ or ❌ records whether that answer was correct. Duration and tool call details appear too, along with two items from the agent itself: a summary of its approach and feedback on the tools. All of this is listed per task in the report generated by the mcp-builder skill's `evaluation.py` script, in Anthropic's anthropics/skills repository.